Sticky notes on the wall of an escape-room booking company read "ask Anthropic", "deploy" and "try it out", and nobody agrees on their order. The goal is letting players create an account as they add the company's connector in Claude.

Sign-up from your connector, part of the Signing in with Claude beta, launches in this sequence:

1. Set up the feature and check the result on the test server.
2. Deploy the changes to the authorization server that the listing uses, then try the **Continue with Claude** dialog box on the connector's test page on claude.ai.
3. Request Anthropic's review, which comes before the dialog box is turned on.

Steps 2 and 3 involve the OAuth app that the live server uses. The team should open that app's **Settings** tab in the Claude Console, and leave the test app aside for both.